The office manager of a small architecture studio sees, on logging in to Claude, that the studio's organization has been paused because of unusual activity. Her own account is in good standing. She thinks the pause is a mistake and wants someone at Anthropic to reconsider it.

The control for this is the "Request a review" option. After she logs in to her Claude account, the restricted account screen lists every organization she belongs to that is on hold. She finds the studio in that list and clicks "Request a review" on it. That click asks Anthropic's Safeguards team to take another look at the organization.

The request is made on the affected organization's entry, so someone who sees several organizations on hold should pick the one they want reviewed.